**Once a subagent has reported back, its work is gone, right? So a follow-up question means running the whole analysis again?**

No. The Claude Agent SDK lets you resume a subagent, the separate agent instance that handled the subtask, so it continues where it left off rather than starting fresh. A resumed subagent keeps its full conversation history: every previous tool call, every result, and its reasoning. Suppose an `endpoint-finder` subagent has cataloged the API endpoints in a codebase. You can resume it and ask for the top 3 most complex endpoints, and it has the context of its first analysis to work from. Resuming requires the agent ID in your prompt and the original session ID in the `resume` option of `query()`.